Setting up Claude API authentication with a key in TypeScript raises two questions. First, where is the key? If it is in the `ANTHROPIC_API_KEY` environment variable, the explicit option below only restates what the Anthropic TypeScript SDK does anyway, and `new Anthropic()` with no arguments is equivalent.

```typescript
const client = new Anthropic({
  apiKey: process.env["ANTHROPIC_API_KEY"]
});
```

Second, what is the key's scope? Personal keys and service account keys scoped to the organization require a workspace ID on requests, which travels in the header `anthropic-workspace-id` and has a per-request option in this SDK.